**Presenting reconciliation gaps in the tres-recon-gaps skill**

The tres-recon-gaps skill of the TRES Finance plugin for Claude Code measures each gap two ways. The token gap is the difference in token units, and the fiat gap is the token gap multiplied by the unit price. Ordering always follows the fiat gap.

By default, rows that share an `asset.symbol` form one group, with the net fiat gap in the group header. A user may ask for grouping by wallet, keyed on `belongsTo.identifier`, with the same sorting. Groups run from largest to smallest absolute net fiat gap, and rows inside a group from largest to smallest absolute fiat gap. A huge token gap worth very little in fiat is still listed, but near the bottom.

Numbers follow fixed conventions. Fiat values appear as "$X.XXXM" from $1M, "$X.XXK" from $1K and "$X.XX" below that. Token quantities appear as "X.XXXB" from 1B, "X.XXXM" from 1M and "X.XXXK" from 1K; smaller quantities get up to 6 significant figures with trailing zeros trimmed. Positive gaps take a "+" prefix and negative gaps take the minus sign "−", not a hyphen. Absolute values, such as on-chain and calculated balances, are unsigned.

Unusual rows have their own rules. A `unitPrice` of 0 puts "—" in place of the fiat gap while the token gap remains visible. A negative `historicalBalance` is shown as-is and flagged visually if extreme. Rows with `pendingTransactionsCount > 0` get an amber badge, warning that confirmation of those transactions may shrink the gap. When an asset filter matches nothing, the user is told "No gaps found for [assets] on [date]".